Two optional Model Context Protocol add-ons that cover the same area could each be built in a way that does not work with the other. Preventing that outcome is one reason MCP extensions are organized into extension repositories and not left independent. The same arrangement also spreads out the governance load, since much of it can be handed to repository maintainers. Both arguments come from SEP-2133 (Extensions), created on 2025-01-21. That proposal is Final and reflects the design as accepted, while the current specification and its changelog remain authoritative.